**I'm scripting an inventory in Python with Boto3. Is there a call that returns every Claude model offered on Amazon Bedrock?**

Yes. Create a Boto3 client for the `bedrock` service, call `list_foundation_models` filtered to the provider `anthropic`, and read `modelId` from each item in `modelSummaries`:

```python
import boto3

bedrock = boto3.client(service_name="bedrock")
response = bedrock.list_foundation_models(byProvider="anthropic")

for summary in response["modelSummaries"]:
    print(summary["modelId"])
```

Be aware of what you get back: these are base model IDs, not inference profile IDs. A base ID looks like `anthropic.claude-opus-5`, while an inference profile ID adds a routing prefix such as `global.` in front. If your inventory needs the profile IDs callable from a region, run `aws bedrock list-inference-profiles` with `--region` set to that region.